A product manager has an idea for a new feature, but her written descriptions keep getting misread by the engineers and designers who would build it. Product managers at Canva, the design and collaboration platform, use Claude for this problem, as Anthropic's customer story about Canva describes. They develop prototypes of new features with Claude and use them to explain concepts visually to engineers or designers. Samantha Garrett, head of Canva's internal AI Solutions team, relayed one product manager's comment: "Claude has allowed me to create prototypes I wouldn't have attempted otherwise, giving me a visual way to communicate my ideas to the team." For that manager, the prototype became the means of showing an idea to colleagues.